**Serving a plugin archive from a private registry**

A private registry that demands authentication before it serves a plugin archive needs Claude Code to send HTTP headers with the request. For a plugin whose source type is `archive`, you supply them in a field named `headers`. On Claude Code v2.1.238 or later, the field can sit next to `source` in the plugin's `marketplace.json` entry. Alternatively, put it on the `url` source from which the marketplace was registered, for example its entry in `extraKnownMarketplaces`.